Edits to a project moved from standalone Claude Design into Claude can reach further than intended or ignore your conventions unless you are explicit. Say which page to change in a multi-page project, and expect an edit to a shared style or script file to appear on every page using it. State your project rules in chat, or have Claude read the file containing them: CLAUDE.md comes along in the move but isn't applied automatically.